**Using Claude Code when an organization doesn't allow API keys**

Some organizations don't allow API keys, and their developers still need a way to sign in to Claude Code. In that situation, creating an API key beforehand is not required of anyone. Each developer can instead authenticate with their Console account. According to Anthropic's changelog, the way to do this from within Claude Code is to run the `/login` command.